Callum, a QA tester, generates an entry token for a video session in the morning and plans to use it for a test run late in the afternoon. He asks how long the token stays good.

If it was made with the code in the Session Join Pattern guide, from the partner-built Zoom plugin in Anthropic's knowledge-work-plugins repository, the answer is 2 hours. The guide's Zoom Video SDK JWT, the signed token needed to join a session, carries two time fields:

```python
iat = int(time.time()) - 30
exp = iat + 60 * 60 * 2  # 2 hours
```

`iat`, the issued-at time, is the current Unix time in seconds minus 30. `exp`, the expiry time, is `iat + 60 * 60 * 2`, so the two hours are counted from `iat`. The Node.js example uses the same arithmetic. A morning token will have expired by late afternoon, so Callum generates a new one shortly before his run.